**I handle compliance for a medical group, and keeping up with Medicare policy changes eats my week. Can Claude help me track them?**

With the CMS Coverage connector, it can. Compliance officers and healthcare administrators can ask Claude about changes to Medicare Part B coverage policy, including recent updates to Local Coverage Determinations (LCDs, the regional policies), new National Coverage Determinations (NCDs, the nationwide policies), and proposed LCDs that are still pending.

A broad starting prompt is "What Medicare coverage policies have changed in the last 30 days?" You can narrow it by topic, as in "Have there been any new NCDs published for cardiovascular procedures this quarter?" Changes to Part A inpatient coverage or Part D formularies won't appear, because the connector covers Part B only.